**Choosing exactly where the cached prefix ends in the system prompt**

Suppose you want a Claude API request to cache a fixed system prompt at a position you pick yourself. Write the system prompt as a list whose entries are text blocks, each with `"type": "text"` and a `"text"` value, then add `{"type": "ephemeral"}` under the `cache_control` key of the unchanging block. That marker is called an explicit breakpoint. A Python SDK example, with `STABLE_PREFIX` as the frozen prompt string:

```python
client.messages.create(
    model=MODEL,
    max_tokens=512,
    system=[{"type": "text", "text": STABLE_PREFIX, "cache_control": {"type": "ephemeral"}}],
    messages=[{"role": "user", "content": question}],
)
```